`Model`, `MaxTokens` and `Messages` belong inside `Params` when a Claude message batch is built with the Anthropic C# SDK. Each request in `BatchCreateParams.Requests` has its own `Params` object, so these three values are set request by request. `CustomID`, the request's label, is one level up: it is a sibling of `Params` on the request entry.

```csharp
Requests =
[
    new()
    {
        CustomID = "invoice-7",          // beside Params
        Params = new()
        {
            Model = "claude-opus-5-6",   // inside Params
            MaxTokens = 1024,
            Messages = [new UserMessageParam { Content = "Hello" }],
        },
    },
],
```